An in-house lawyer at a furniture maker has a competitor's letter demanding that the company drop a product name. She has read an options memo about it and wants to know what happens once she picks a path.

She is using the `/ip-legal:cease-desist` skill from the ip-legal plugin in Anthropic's claude-for-legal repository. Its receive mode triages an incoming cease-and-desist letter into a memo with a recommendation. The last step, Step 7 (Hand off), routes the matter on two inputs: the memo's recommendation and the user's confirmation. A firm response goes to send mode, negotiation opens a holding letter or negotiation track, and pre-empting or filing to cancel goes to outside counsel. Complying or ignoring is logged and the triage record is closed. She starts the run with the letter's path:

```
/ip-legal:cease-desist --receive ~/Downloads/incoming-cd-acme.pdf
```